A game studio wants its agent to work with GitHub through a tool server that the team trusts, without confirming each call. The developer has declared the server in one place and needs the no-confirmation rule to attach to that exact server.

In Claude Managed Agents (beta), a name links the two. The `mcp_server_name` of an `mcp_toolset` entry, which stands for an MCP server's tools, must match the `name` of a server in `mcp_servers`. In Python:

```python
agent = client.beta.agents.create(
    name="Dev Assistant",
    model="claude-opus-5-6",
    mcp_servers=[
        {"type": "url", "name": "github", "url": "https://mcp.example.com/github"},
    ],
    tools=[
        {"type": "agent_toolset_20260401"},
        {
            "type": "mcp_toolset",
            "mcp_server_name": "github",
            "default_config": {
                "permission_policy": {"type": "always_allow"},
            },
        },
    ],
)
```

Both places say `github`. The `always_allow` permission policy lets that server's tools run without confirmation.